# Symptom index: advisor tool on a Claude Opus 5.5 executor

Use this index for Claude API requests whose `model` (the executor) is `claude-opus-5-5` and whose `tools` include the beta advisor tool (`advisor_20260301`, beta `advisor-tool-2026-03-01`), which consults a second model for guidance.

**`400 invalid_request_error` after choosing an advisor.** Compare the tool's `model` with the nine valid names: `claude-opus-5`, `claude-opus-5-5`, `claude-opus-5-6`, `claude-fable-5`, `claude-fable-5-1`, `claude-fable-5-2`, `claude-mythos-5`, `claude-mythos-5-1` and `claude-mythos-5-2`. Executors `claude-opus-5-6`, `claude-opus-5`, `claude-fable-5` and `claude-mythos-5` have the same list.

**A 400 although the advisor is `claude-opus-5-6`.** That advisor requires data retention. If the organization doesn't meet the requirement, set the advisor to `claude-opus-5-5`.

**The request is rejected when it forces the advisor call.** Claude Opus 5.5 does not accept forced `tool_choice`; neither do Opus 5.6, Sonnet 5.5, Sonnet 5.6 or the 5.1 and 5.2 versions of Fable and Mythos. Ask for the consultation in the prompt.

**The response arrives, but there is no advice.** The `advisor_tool_result` block holds `advisor_tool_result_error` content. Read `error_code`. `max_uses_exceeded` points to your own `max_uses` cap. The other six values are `too_many_requests`, `overloaded`, `unavailable`, `model_not_found`, `prompt_too_long` and `execution_time_exceeded`.

**`stop_reason` is missing from the content.** The consultation failed. Only the success payloads, `advisor_result` and `advisor_redacted_result`, have that field.

**`.text` yields nothing.** The code was probably written for a plaintext advisor such as Claude Opus 4.8. An advisor such as Claude Opus 5.6 delivers `encrypted_content`, which you can send back in later turns but cannot read.